The developer of a recruiting tool built a webhook handler that approves tool calls for an agent that updates candidate records each morning. It listens for the session going idle. On a newer recurring job, some calls sit unanswered, the session still shows as running, and the handler was never invoked.

The newer job is a Claude Managed Agents scheduled deployment (beta header `managed-agents-2026-04-01`) created with this setting:

```json
{"async_tools": {"type": "enabled"}}
```

It gives each run's session async tools, which change how a client answers calls. With async tools, the `session.status_idled` webhook might not fire for a call that is awaiting approval. Since no client is attached to a scheduled run, an unanswered call waits indefinitely. The developer keeps the webhook handler and adds a second check that lists the events of `running` sessions, finds calls waiting for approval, and answers them.